**Q: My worker connects to an MCP server at 3 a.m., when nobody is around to log in. I thought MCP authorization always needed a browser. Am I stuck?**

You aren't stuck, because the browser step belongs to only one flow. The standard Model Context Protocol (MCP) authorization flow is interactive: a browser opens, the user logs in, and the user grants permission. That design works well for humans, and it breaks down when no user is present, as with your overnight worker. The OAuth Client Credentials extension (`io.modelcontextprotocol/oauth-client-credentials`) exists to solve this problem. With it, the worker authenticates using credentials that belong to the application, and it receives an access token with no browser redirect and no user interaction.